The `time-config.md` reference file belongs to the `onboarding` skill of the Claude for Manufacturing plugin, in the anthropics/claude-plugins-official GitHub repository. It covers a time interview and an offset self-check, and it names cross-system timestamp alignment and shift-boundary definition as the highest-risk correctness issues in the plugin. The interview and the check are the only place where those two things get established. What they find goes into the `## Plant context` source clock table and the site blocks, following `config-profile.md`.